**GitHub Enterprise requests can be sent to Anthropic too**

Even when every repository in a Claude Code session lives on github.com, a request to a GitHub Enterprise host your organization registered with Claude can be decrypted and sent whole to Anthropic. Requests to github.com, which serves git, and to GitHub's archive, upload, and API hosts are treated that way, with Anthropic issuing them under the session's GitHub identity. This is the self-hosted Agent Proxy's GitHub relay, active in sessions that use the claude.ai-provided access called Anthropic-managed git.